**Leftover thinking budgets and the error they trigger**

Imagine a service built for Claude Opus 4.1, 4.5 or 4.6 whose Messages API calls include `thinking={"type": "enabled", "budget_tokens": 10000}`. Someone updates only the model ID to `claude-opus-5-6`, and those calls begin failing with status 400. The thinking budget is the cause, and it has to give way to adaptive thinking and an effort level. Claude Opus 5.6 reports the problem with this text:

```text
"thinking.type.enabled" is not supported for this model. Use "thinking.type.adaptive" and "output_config.effort" to control thinking behavior.
```